The initiating-coverage skill, part of the equity-research plugin in Anthropic's anthropics/financial-services repository, sets a checklist between Task 4 (Chart Generation) and Task 5 (Report Assembly). It requires at least 25 chart files, and each one must open and display correctly. Charts are saved at 300 DPI for print quality and named by the convention `chart_##_description.png`. A chart index lists every file with its category, and all charts are packaged in one zip file before work moves on to the report.